A game studio has an agent that rebuilds asset bundles. The commands run in disposable containers, where a small program asks the studio's agent server for jobs. The developer's first idea is to hand that program the same secret that the studio's main application uses.

In self-hosted Claude Managed Agents, where you host both the service and the sandboxes, such a program is a worker: an `ant beta:worker` command or an SDK worker that polls the server and runs the agent's shell and file tools. Workers that poll the server hold an environment key. That key authenticates the work queue of one environment, along with the sessions of that environment.

The admin CLI, `cma-server-admin`, creates environments and their environment keys. The studio creates an environment with it and gives the resulting key to the polling workers. The server API key stays with applications and the two CLIs.